After reloading her editor, Priya, a front-end developer, types a question without touching the stylesheet that is already open. She notices that the file's location went along with her message, and she wants to know why and how to stop it.

This comes from Claude Code 2.1.334. Before that release, the VS Code extension sent the open file's path only after a click in the file. Version 2.1.334 changed it so that the path goes with the user's next message right after VS Code starts or reloads, with no click needed.

The setting that turns the behavior off is:

```
claudeCode.attachOpenFile
```

Priya can leave things as they are when she wants Claude Code to get the path of the file she has open, or use that setting to switch it off.